`/v1/organizations/webhooks`, the organization webhooks endpoints of Anthropic's Admin API, are an exception to how workspace binding treats `org:admin` OAuth tokens. On Admin API endpoints, such a token is not confined to the workspace it is bound to. A token bound to a workspace other than the Default Workspace, however, cannot use the webhooks endpoints. They take an Admin API key, or a token bound to the Default Workspace or to no workspace.